On Monday, the monthly ceiling for the whole company is twice what it was on Friday. Marta, who owns the budget, wants to know whether a person raised it or an automation did.

The Claude apps gateway keeps that record. Every mutation made through its admin API writes a row to `admin_audit` holding the state before and after the change, in the same transaction as the change itself. Each row is attributed in one of two forms. `admin-key:<id>` means the call used an `x-api-key`, and the `id` names that key. `oidc:<sub>` means the call used a gateway bearer token, and `sub` is the stable user ID from the identity provider.

Marta reads the trail, newest first, with `GET /v1/organizations/spend_limits/audit`. Attribution is clearest when Terraform, CI, and each automation have their own key and human admins use bearer tokens.